**Claude tidied up my memory and a line I wanted is gone. I figure I've got 30 days to get it back, right?**

You have less time than that. On Pro, Max, and Ultra plans, Claude reviews your memory in the background, and the lines it removes are kept for up to 30 days and then deleted. To ask for a restore, though, you must contact Anthropic's support team within 14 days.

Avoid pausing or resetting memory if you want the line back. Either action stops the review, and the kept lines are then usually deleted within a week.

As with other deleted data, copies can remain in Anthropic's systems for up to 30 more days, or longer where the law or Anthropic's safety policies require.